# Forum thread: "Nightly summary PDF never reaches us after self-hosting"

**Original post.** We use Claude Managed Agents (beta, header `managed-agents-2026-04-01`). Our agent builds a nightly summary. On Anthropic's cloud sandboxes it always ended up in `/mnt/session/outputs`. We switched to a `self_hosted` environment, where the `ant` CLI worker runs the agent's tools on our own machine, and that folder doesn't exist. Is the worker broken?

**Accepted answer.** The worker is fine. On cloud sandboxes, the session's system prompt instructs the agent to copy final deliverables into `/mnt/session/outputs`. A self-hosted environment drops that instruction and has no such directory. The worker also uploads nothing, so your PDF is wherever the agent wrote it, typically under the working directory.

Check which directory that is. The worker uses the current directory unless you pass `--workdir` (SDK workers: `workdir`, or `Workdir` in Go). `/workspace` is not the default. It is the working directory in the self-hosted samples, and it is where cloud sandboxes keep skills and repositories.

For a predictable location, write one directory's full path into your agent's system prompt. The worker's file tools must be able to write there. With `--workdir /workspace`, use `/workspace/outputs`.

**Follow-up.** Could we point it at a shared volume outside the working directory?

**Reply.** Not with the CLI worker. A location outside the working directory needs an SDK worker, with that directory added to `allowed_roots` (TypeScript: `allowedRoots`; Go: `AllowedRoots`).

**Another reply.** If you settle on a working directory other than `/workspace`, edit the system prompt for that as well, so Claude can locate the skill files.